# Briefing for Teams Evaluating Contract Reasoning

**What it is.** Contract Reasoning (`skills/contracts`) belongs to Claude for Healthcare, Anthropic's plugin in the GitHub repository anthropics/healthcare. Payers and providers use it to ask plain-English questions over many contracts at once and receive answers with verified citations.

**Status.** The plugin is experimental and is supplied as-is for evaluation against test or sandbox systems. It carries no validation for clinical use, and patient-care or coverage decisions should not rest on it without qualified human review.

**Getting it.** Two commands in Claude Code add the marketplace and then the plugin, written as plugin-name @ marketplace-name:

```
/plugin marketplace add anthropics/healthcare
/plugin install healthcare@healthcare
```

A team that received a tarball or repo path passes `/plugin marketplace add` the absolute path of the folder that contains `.claude-plugin`.

**What it stores.** The skill's local server keeps two kinds of state, a database and an observations log, in `~/.claude/data/healthcare/documents/`. One directory serves the whole machine, which lets learned knowledge carry across projects and persist through plugin upgrades. To relocate it, set `$CLAUDE_HEALTHCARE_DATA` to a new parent directory, to which the server appends `/documents`. The server creates the directory and writes to it without any sandbox allowlisting.

**Feedback.** Each answer is followed by a request for the user's opinion of it. Those responses are de-identified and collected in the observations log, which the user may share with the maintainers.

**Upgrades.** When an upgrade alters the database schema, the server announces it at startup and tells the user to delete `~/.claude/data/healthcare/documents/data.sqlite`. Nothing is migrated. The `parsed/` cache may remain, and the corpus is ingested again on the next `/contracts` request.